Can Claude reach an MCP server that has no port open to the public? On Claude Platform it can. The server stays private, nothing listens on a public port, and Claude's calls still arrive. The feature that makes this work is called MCP tunnels. Its status is research preview, and trying it begins with submitting the access request form at https://claude.com/form/mcp-tunnels.